Some GoHighLevel requests have nothing to do with following up on leads, or simply ask what MakeBox can do in GoHighLevel. For reading or changing those other parts of GoHighLevel, and for cases where no other installed skill fits, the Lead Follow-Up for GoHighLevel plugin from MakeBox provides the skill `more-gohighlevel-tools`.